**Q: Model value for a Bedrock agent in Terraform: plain model name or something else?**

Use an inference profile ID. When the Anthropic Terraform provider (`anthropics/anthropic`, in beta) is configured with `platform = "bedrock"` for Claude Managed Agents on Amazon Bedrock, an agent's model is given as an inference profile ID, for example:

```
us.anthropic.claude-sonnet-5-5
```

Enter the whole ID, including the `us.anthropic.` prefix in that example. For the exact argument that holds it, check the resource's page on the Terraform Registry or `docs/resources/` in the `anthropics/terraform-provider-anthropic` repository, and stick to the provider's Amazon Bedrock types.